**`expires_in` describes the access token, not the ID token**

`expires_in` is `3600` in the token response for signing in with Claude (Beta Service), matching the 1-hour life of `access_token`, whose `token_type` is `Bearer`. The ID token is shorter-lived and expires 10 minutes after issue. Sign-in doesn't use the access token at all, because `id_token` is the only field in the response that identifies the person. The granted scopes are listed in the response's `scope` field.